A site reliability engineer sets a security value in a daemon's config file, yet the running process behaves as if a different value were in force. Something replaced her setting, and nothing told her.

Two patterns in the Configuration Interaction Audit describe how that can happen. The audit is stage 3 of the attack-surface-analysis skill in the Claude Security plugin for Claude Code. A normalization override is configuration-loading code where one option's value rewrites another's, so later reads see the overridden value with nothing marking the change. A precedence override is one internal variable writable from two sources, such as the config file and the command line, where one source silently wins. Claude checks the target's code for both when auditing its runtime options.